**Q: Where does Anthropic's cookbook show writing your own skill, and what examples does it build?**

Notebook 3 of the Claude Skills Cookbook, "Custom Skills Development," handles this. Its path is `notebooks/03_skills_custom_development.ipynb` under the `skills/` folder of the anthropics/claude-cookbooks repository. A skill is a package of instructions, executable code and resources that gives Claude a specialized capability, and this notebook is about creating your own. It builds a financial ratio calculator and a company brand guidelines skill, then takes on a financial modeling suite as its advanced example. The notebook also covers best practices, with a link to https://docs.claude.com/en/docs/agents-and-tools/agent-skills/best-practices, and security considerations.